# Welcome Note to a Teammate Joining Our Claude Fable 5 Project

Hi Tomasz,

Before your first week, here is some background on the model behind our research assistant.

We run Claude Fable 5, which Anthropic now classes as a legacy model. You can still call it, but Claude Fable 5.2 is the current Fable model, and Anthropic suggests that Fable 5 users consider moving to it. Evaluating that migration will be one of your early tasks.

You will hear several clouds mentioned in planning meetings, because Claude Fable 5 is offered in seven places. One is the Claude API. Three are on AWS: Amazon Bedrock, Amazon Bedrock (bedrock-runtime) and Claude Platform on AWS. Two are variants of Claude Models on Google Cloud, one Google managed and one Anthropic managed. The seventh is Microsoft Foundry.

You may also wonder why our code never sets a thinking budget. Claude Fable 5 uses adaptive thinking, and it is always on. The model itself decides how much to think, and the effort parameter steers that decision. Setting `budget_tokens` by hand is extended thinking, a mode of earlier models. If you try other models, Claude Fable 5.2, Opus 5.6 and Sonnet 5.6 also have adaptive thinking always on. Claude Haiku 5.5 is listed as adaptive, without the "always on" label.

Last, a request to Claude Fable 5 can meet a classifier refusal. The `fallbacks` parameter handles that case by retrying the request on another Claude model, so get familiar with it before you touch our error handling.

See you Monday,
Priya